**Keeping Outlook conversations while fixing authentication**

Saved Outlook conversations can be lost for nothing when a Claude for M365 user on a gateway, Bedrock, Vertex AI, or Foundry connection follows a 401 message straight away. If neither the connection details nor the sign-in have changed, the error remains afterward. The token, the Entra ID group membership, any required enterprise application assignment, and the OIDC trust or OAuth client setup should be examined beforehand, even when the message recommends signing out. The action that erases those conversations is logging out.